Claude Code sessions on self-hosted runners can open connections to other hosts directly when no network rules confine those runners to the proxy. Anthropic attached this warning to its December 18, 2026 beta release of the self-hosted Agent Proxy for Claude Code, the Linux program an organization runs in its network between the sessions and the services they call.